**Same reply, shorter program: simplifying a multi-tool Claude agent**

An example Python agent on `claude-opus-5-6` checks a day's calendar and books a conflict-free planning session. Written by hand against the Claude API, it needs a `while` loop on `stop_reason` and `input_schema` dictionaries stored apart from the tool logic. A second version prints identical output in about half the lines, drops the manual loop, and places the schema beside the function that implements each tool. That second version uses the tool runner, `client.beta.messages.tool_runner()` in the Anthropic Python SDK's beta namespace.